# Troubleshooting: tab problems in a custom browser driver

These symptoms apply to drivers for the beta browser toolset in the Anthropic Python and TypeScript SDKs. The state report is what the driver returns from `_browser_state` (Python) or `browserState` (TypeScript), and the SDK builds the `browser_state` block from it.

**"My `list_tabs` return value isn't in the result."** That is by design. `new_tab` and `switch_tab` return a tab entry, `list_tabs` returns a list of entries, and `close_tab` returns nothing, but for all four Claude reads the `browser_state` block alone. If the tab information looks wrong, inspect the state report.

**"A tab is missing, or none is marked active."** The report must list every open tab. Whenever at least one tab is open, exactly one must be active. The API also places limits of its own on the report.

**"An action hit the wrong tab."** Look for a member that accepts a `tab_id` and ignores it. Each such member must act on the tab that the ID names.

**"The run stopped when my code read a closed tab's details."** If that read threw inside the state method, the SDK raised `ToolsetUsageError`, which ends the run. Converting the failure to `ToolError` doesn't help there: any exception from that method has the same result.

**"A long tab URL looks shortened."** The SDK cuts tab URLs, download URLs and the URL returned by `navigate` at 4,096 characters. It also trims the ends and replaces line breaks and other control characters with spaces. It does no parsing, so credentials in a URL, `file:` paths and `data:` contents are visible to Claude exactly as the driver supplied them.